Why would an accepted application still leave an organization with nothing it can use? Anthropic's Verification Portal, where companies apply to programs, may take a request even from an organization that falls outside the limits. Turning on HIPAA readiness is one thing that rules an organization out, and certain Anthropic access programs are incompatible as well. Applicants therefore check the limits first when they request Enterprise Frontier Safeguards (EFS), which is in beta, Enterprise Data Controls, or the data retention exemption.